The `onboarding` skill of the Claude for Manufacturing plugin configures a multi-site plant site by site, with shared values inherited. The skill warns that getting this wrong means one plant's shift boundary is silently applied to another. A plant with only one site still receives one site block, named `(default)`, so that adding a second site later changes nothing about how the first one is read.